**Q: Our bank has its own palette and uses Calibri. Are the S&P Global tear-sheet colors fixed, and what are they?**

They can be changed. The `tear-sheet` skill in the S&P Global plugin (anthropics/financial-services) presents its Style Configuration as defaults that a firm can modify for its brand. It names three common changes: swapping the color palette, changing the font (it notes that Calibri is standard at many banks) and updating the disclaimer text. The default colors are:

- Primary, for the header banner background and section header text: navy #1F3864
- Accent, for signature section highlights: #2E75B6
- Table header row fill: #D6E4F0
- Alternating table row fill: #F2F2F2
- Table borders: #CCCCCC
- Header banner text: #FFFFFF